Full detail is the default in Claude for Manufacturing when a plant has not chosen how its reports should be laid out. The alternative is summary-first, with the detail behind it. Two skills, `ncr-writeup` and `root-cause-capa`, look up this preference in the profile. It comes from a single optional question on report depth, which the `onboarding` skill asks during setup and does not repeat once it has been deferred.